On Claude Models on Google Cloud (Google managed), zero data retention (ZDR) has to be kept off one Google Cloud project in particular: the one that serves end customers who aren't approved. End customers are a platform's own customers, and the rule applies where they apply directly to Anthropic for ZDR. Anthropic's approval determines which of them can use ZDR on Covered Models.